**Troubleshooting Claude's voice mode: interruptions, noise, and the wrong language**

These entries cover voice mode, the spoken-conversation feature in Claude Mobile, Claude Desktop, and Claude on the web.

*Claude started answering before I was done.*
In hands-free mode, the default, Claude listens the whole time and replies when you finish a thought. The mode is designed to let natural pauses pass without cutting you off. When an interruption does happen, begin talking again, and Claude stops to listen.

*Claude can't separate my voice from the sounds around me.*
Hands-free mode works best in quiet environments. In a crowded room, on a busy street, or with other people talking nearby, change to push-to-talk mode. You hold a button for as long as you speak and let go when you finish, so you have more control over when Claude is listening.

*Voice mode opened in a language I didn't pick.*
If you have never chosen a voice language, voice mode may start in the language of your device. For the conversation in progress, you can ask Claude to switch languages. To set the language itself on mobile, open Settings > Voice and dictation and tap "Language" under Voice mode. On the web and desktop, use Settings > Capabilities, then Voice > Spoken language. Should Voice not appear on that page, go to Settings > General, then Voice > Language. Languages other than English are in beta.

*I changed the app's display language, but Claude still speaks the old one.*
A voice language that you have already chosen stays in place when the display language changes. Update it through the voice language setting described above.